**Q: I saved my Claude Code cloud environments as Trusted and Custom, and I don't see those levels in the dialog. Do I need to rebuild them?**

No rebuild is needed. The **Network access** field takes **None**, **Limited**, or **Full**, and an environment saved as **Trusted** or **Custom** keeps reaching the same hosts. It opens under one of those levels:

* **Trusted** opens as **Limited** with **Allow package managers** checked.
* **Custom** opens as **Limited**, with its **Allowed domains** list and the **Allow package managers** checkbox as you set them.
* **Custom** opens as **Full** instead if its list contained a bare `*`.

So a former **Custom** environment showing **Full**, which allows any domain, had a bare `*` entry in its list.